**Claude apps gateway for request-level audit logging**

A Claude apps gateway is a self-hosted gateway that sits between Claude Code developers and the API provider, and it records a per-request audit log with identity provider (IdP) identity. Anthropic recommends a gateway when an organization needs request-level audit logging or wants to route traffic by data sensitivity, and another LLM gateway can be used in its place. Sessions that pass through a gateway aren't eligible for Claude Code's HIPAA configuration.